The marketing coordinator at a small pet supplies retailer has a list of ideas for the spring: a welcome offer that appears on screen, a newsletter form, a series of emails, and a way to win back people who fill a basket and leave. Her manager wants evidence of which ones earn money. The shop runs on WooCommerce.

WooCommerce Sales & CRO - Automations.app, a plugin in the Claude marketplace, is used for this in two stages. First comes planning, which covers popups, signup forms, email campaigns and cart recovery, matching the four ideas on her list. Testing follows, to see which changes drive more sales and profit. Because profit is named alongside sales, the testing stage speaks to her manager's question about earnings as well as order volume.